A bakery owner has ten minutes between batches and wants to know where the urgent parts of a contract review will be. The worked SaaS (software subscription) example for the contract-review skill in Anthropic's Small Business plugin shows the layout, in this order:

1. A short contract summary.
2. Red flags, labeled "push back before signing."
3. Yellow flags, labeled "negotiate if possible."
4. Green key terms to note.
5. A negotiation playbook table.
6. A disclaimer that the review is not legal advice.
7. A note on an exported redline DOCX, a Word file with the suggested changes tracked.

With little time, the owner can read the summary and then the red flags, since those are the items to raise with the vendor before signing. The example is the file flagged-summary-saas.md in the anthropics/knowledge-work-plugins repository.